A consultant named Diego moves between client repositories and keeps losing track of which source set a given value. He has been opening settings files one at a time and comparing them by eye.

In a Claude Code mod, a `settings.read` hook receives `e.layers`, an array holding one `{ source, settings }` object for each source in use that holds settings. The order runs from lowest precedence to highest: `plugin`, `user`, `project`, `local`, `flag`, `policy`.

```javascript
on('settings.read', async ($, e, next) => {
  $.ui.log(e.layers.map((l) => l.source).join(', '))
  return next(e)
})
```

The field needs Claude Code v2.1.304 or later, and it is empty under `claude plugin test`, so Diego has to check it in a real session. On a Team or Enterprise login or a managed machine, the built-in guard can skip the hook in a mod he installs or loads with `--plugin-dir`.